Returns at an outdoor clothing shop pass through Claude, which writes a paragraph about each request. A pattern then hunts for "refund", "exchange" or "store credit". It broke on "a refund isn't appropriate here", and the developer is on the fifth patch.

Needing a regex to pull a decision out of Claude's output is a clear sign that the decision should have been a tool call. With tool use on the Claude API, the developer describes an operation and the shape of its input in a schema, here a tool for recording the return outcome with fields for the decision and the reason. That tool goes in the request's `tools` array. When Claude calls it, the response carries a `tool_use` block holding the tool name and a JSON object of arguments, which the code reads directly. The structure lives in the schema, and the text parsing goes away.